**Briefing: Zoho WorkDrive in the Claude marketplace**

Zoho WorkDrive is one of the connectors listed in the Claude marketplace, at `claude.com/marketplace/plugins/zohoworkdrive`. The listing uses two names for it, the Zoho WorkDrive MCP Server and the Zoho WorkDrive MCP connector, and it gives both the same purpose: letting AI assistants manage files and folders using natural language. The page carries an "Add to Claude" link.

*What it works on.* The connector handles files and folders, and its reach extends across WorkDrive.

*What it can do.* According to the listing, the connector can perform five kinds of action on those files and folders across WorkDrive. It can search them, access them, organize them, upload them and manage them.

*Which tools it lists.* Under the heading "Tools", the Zoho WorkDrive entry names four items:

- `ZohoMCP_executeTool`
- `ZohoMCP_getFeatures`
- `ZohoMCP_getSchema`
- `ZohoMCP_listTools`

All four names begin with the prefix `ZohoMCP_`. None of them contains the word "file", "folder", "search" or "upload", so the connector's file abilities have to be learned from its written description, because the tool names do not spell them out.